A principal investigator works with NIH-controlled data that cannot leave her lab's machines, and she assumes that AI analysis tools are closed to her group.

Anthropic's Claude Science adoption roadmap addresses this case. Claude Science runs locally as a daemon, a background program on a host that the organization chooses. For groups working with NIH-controlled data, patient-level data, or sponsor IP that cannot leave the lab's machines, the roadmap says this local-daemon model is the design that makes Claude Science deployable where a SaaS (software-as-a-service) product would not be.

The roadmap attaches a condition. Before the first scientist points Claude Science at a controlled-data folder, quality, IT security and data privacy should review three things: the install footprint, the network allowlist and the compute-dispatch targets, which are the places where compute jobs are sent. Her first step is to request that review.